An operations engineer at a shipping-container broker creates a Microsoft Foundry deployment of Claude Opus 5.6 for a quote-drafting tool. He is tempted to rename it `quotes-prod` to match team conventions and asks what that would change for the application code.

On Foundry, a request identifies its target by deployment name. New deployments default to the Claude API model ID, or to the alias when the model has one. Left alone, this deployment is called `claude-opus-5-6`, and the code sends that string. If it is named `quotes-prod`, the code has to send `quotes-prod`.

His other question is whether Foundry keeps a separate retirement calendar. It doesn't: Microsoft Foundry follows the Claude API lifecycle schedule, so the team can plan the deployment's upgrades around the same dates that apply to the Claude API.